**Briefing: The LILT Plugin in the Claude Marketplace**

LILT appears among the plugins in the Claude marketplace, the part of claude.com where partner listings are presented. Its listing page is at https://claude.com/marketplace/plugins/lilt and carries the tagline "High-quality translation with human verification." An "Add to Claude" link on that page is how a user adds the plugin.

*What LILT says the plugin is for.* LILT describes the plugin as a way to put translation directly into a user's Claude instance. The translation is described as both high-quality and guaranteed, and these are LILT's own characterizations. The listing also says the integration brings "your brand's unique context where you already work," meaning that the brand's context comes along into Claude.

*How content gets translated.* According to LILT, a simple prompt is enough to submit content for brand-aligned translation. Two routes are offered:

1. Translation by customized AI.
2. Human-verified translation.

LILT claims that this arrangement ensures the highest quality while the user maintains full control.

*Reading the claims.* The words "guaranteed," "highest quality" and "full control" all come from LILT's description of its own product in the marketplace. The tagline singles out human verification, but LILT's fuller description makes clear that human-verified translation is one of two options, alongside customized AI.